An internal-tools developer is building a dashboard for a company with two Microsoft directories. It shows changes to the file classifications that the Claude organization blocks, and her first draft cannot tell which classification changed or which directory it came from.

Two required string fields in the Claude Compliance API answer both questions. `GET /v1/compliance/activities` returns an `org_purview_sensitivity_label_updated` activity when a Microsoft Purview sensitivity label is added to or removed from the organization's list of blocked labels. In it, `label_id` is the ID of the sensitivity label in Microsoft Purview, and `entra_tenant_id` is the directory (tenant) ID of the Microsoft Entra tenant that the label belongs to.

```
GET /v1/compliance/activities?activity_types[]=org_purview_sensitivity_label_updated
```

She can group rows by `entra_tenant_id` and identify each label by `label_id`. The activity has no field for the label's name.